**Briefing for Google Workspace admins: Claude for Google Workspace**

**Subject.** Claude for Google Workspace is an Anthropic add-on, in beta, that covers Google Docs, Sheets and Slides.

**Deployment.** An admin can deploy the add-on from the Google Admin console to a domain or to selected groups. Users can also install it from the Google Workspace Marketplace, and Workspace admins can control who does so.

**What Claude can reach.** Claude can read the file in which a user opens it, including any text, cells or slides that the user has selected. It can also read the connectors that the organization has enabled, a connector being a link that pulls context from another tool into the sidebar. Claude's access matches the user's existing Google sharing permissions, which means that it reaches only what that user already can.

**The Sheets permission.** One permission extends beyond the open file. With Google's Sheets permission, Claude can also read, change and delete any spreadsheet that the user can open.

**Data handling.** The governing documents depend on the plan. Data on team and enterprise plans is handled according to Anthropic's Commercial Terms and DPA. Data on consumer plans is handled according to Anthropic's Privacy Policy.

**Organizations with two suites.** Claude for Microsoft 365 is the counterpart that covers Excel, PowerPoint, Word and Outlook. Anthropic says that an organization using both suites will find the sidebar familiar, and that teams can use Claude in whichever suite they work in.